# Troubleshooting built-in tools in Claude Desktop on third-party (3P) deployments

### Every WebFetch call in Code sessions fails

Before fetching a page, Claude Code's WebFetch tool asks `api.anthropic.com` whether the domain is on Anthropic's content blocklist. If your network blocks that host, every fetch fails. Set `skipWebFetchPreflight` (boolean, since version 1.37937.0, off by default) to `true`, and Code sessions fetch without contacting that host for the lookup. While the key is off and the host is reachable, each fetched hostname is sent to Anthropic. No lookup happens at all when `disabledBuiltinTools`, the list of blocked tools, contains the name `WebFetch`.

### Users are prompted for a tool they had marked "always allow"

Check `builtinToolPolicy` (since 1.8089.0), which maps tool names or rules to an approval setting. An `ask` value makes each matching call wait for approval and turns off saved "always allow" choices for that tool. This is the intended behavior. The key sets approval only, and blocking a tool is the job of `disabledBuiltinTools`.

### A rule like `Bash(curl *)` produces no prompt

There are two likely causes. Claude Code managed settings usually win over rule-style entries in `builtinToolPolicy` without `parentSettingsBehavior: merge`, although a plain tool name such as `Bash` still applies. The device may also run an older version, which drops these rules and runs the tool unprompted. Update all devices before relying on rules.

### Charts or memory have disappeared

Look in `disabledBuiltinTools` for `mcp__visualize__show_widget`, the tool that draws charts, or `mcp__memory`, which is memory outside Code.

### A plugin still acts although a tool is disabled

`disabledBuiltinTools` doesn't stop all plugin code or hooks. A connector call made by a hook is stopped only in Code.